# Design note: what stays on one device with plugins in Claude Desktop for Claude for Government

A plugin gives Claude new capabilities in a single step by packaging things like skills, slash commands, sub-agents, and hooks. Three behaviors of plugins in Claude Desktop for Claude for Government are tied to the individual machine, which matters to anyone who works on more than one device.

**Adding your own plugin is per device.** Where administrators allow users to add their own plugins, **Plugins > Add** offers two paths: install from the plugin's `.zip` file, or have Claude build one. Either way, the plugin is added only on the device in use. A person who uploads a plugin on a laptop has not added it on a second workstation.

**Hooks execute locally.** A plugin's hooks run at defined points during a session, on the user's machine. This is relevant when deciding whether to upload a package, because uploaded plugins are not controlled by Anthropic. Claude Desktop shows a notice telling users to install only plugins they trust.

**Removal holds on the device.** Opening an installed plugin under **Plugins** shows what it provides and offers controls to turn it on, turn it off, or remove it. After removal, the plugin remains gone from that device. Automatic installation by administrators makes no exception to this rule, since a plugin set to install automatically also stays removed once the user removes it.